Batch processing and the Files API are two Claude API features that the Claude for Foundation Models Swift package (beta) leaves out. The package makes Claude a server-side language model in Apple's Foundation Models framework and can surface only what that framework's provider protocol expresses. Apple's protocol has no representation for batches or for the Files API, so an app built on `LanguageModelSession` with Claude cannot use either one through the package.